**Header or body? I keep seeing conflicting answers on where `thinking-binding-controls-2026-08-01` goes on Bedrock.**

The answers conflict because Amazon Bedrock has two entry points. This beta, which enables the thinking block-binding controls (`thinking.block_binding` and `input_transformations`), has one name everywhere, and only its placement changes.

With Claude in Amazon Bedrock, send it in the `anthropic-beta` header. Google Cloud Vertex AI uses that HTTP header too:

```
anthropic-beta: thinking-binding-controls-2026-08-01
```

With the Bedrock InvokeModel API, it goes in the `anthropic_beta` body field:

```json
{
  "anthropic_beta": ["thinking-binding-controls-2026-08-01"]
}
```

Note the spelling difference: the header has a hyphen and the body field has an underscore.